**tlog-tiles is designed around cacheable static files, so I planned to front the Access Transparency log with a CDN. Any objection?**

Yes: a shared cache doesn't belong in front of the transparency log endpoints (beta) of the Compliance API. Every response includes `private` in `Cache-Control` and carries `Vary: x-api-key`, which limits caching to the client that made the request.

That client can keep two kinds of response: full tiles, which hold Merkle hashes, and full entry bundles, which hold leaf bytes. They never change and come with this header:

```text
Cache-Control: private, max-age=604800, immutable
```

Nothing else is immutable. Partial tiles, checkpoints, proofs, keys and errors are all served as `private, no-store`.